`anthropic-version` is an optional string header on the Claude API's beta Add RBAC Group Member endpoint, which adds a User to an RBAC Group in a Claude Enterprise organization. The API reference example for the endpoint sends it with the value `2026-10-21`, written as a curl option:

```bash
-H 'anthropic-version: 2026-10-21'
```

Because the header is optional for this endpoint, a request to `POST /v1/organizations/rbac_groups/{rbac_group_id}/members` is not required to include it.